Compiling a JSON output schema can cause the Claude API to return a 429 or 529 error, and structured outputs code for Claude Sonnet 5.6 should retry both. Upgrade to the newest release of your SDK before updating the code that reads responses. Parsing is another place where a failure can surface: Python and TypeScript applications need a handler for the JSON error that can come from `client.messages.parse()`.